Someone who has been handed the setup of one Slack channel in Claude Tag needs two things to begin: membership in that channel in Slack, and any reply that Claude has posted there. Each reply carries a **Configure** link, and following it leads to a tabbed page on claude.ai, the channel's Configure page. The person working this way is called a channel manager, an Enterprise plan role that lets an organization member set up Claude in assigned channels without being an Owner.